The Claude Opus 5 migration checklist for Claude Fable 5.2 also serves code running on Claude Opus 4.8. Work through it with `claude-opus-4-8` as the model ID being replaced by `claude-fable-5-2`. Then run a fresh effort sweep, a comparison of `effort` levels on your own evals, instead of reusing a setting that was tuned for Claude Opus 4.8.